**`networkPolicy` values in the MCP tunnel Helm chart**

The `networkPolicy` values control Kubernetes traffic rules for the pod installed by Anthropic's Helm chart for Claude Platform MCP tunnels (research preview). `networkPolicy.ingress.enabled` defaults to `true`, which denies ingress to the proxy pod. Setting `networkPolicy.egress.enabled: true` additionally restricts outbound traffic. When it is on, fill `networkPolicy.egress.mcpServers` with pod label selectors or CIDR ranges that cover the upstream MCP servers. A separate value, `networkPolicy.egress.cloudflaredEgressCIDRs`, allows the cloudflared container's egress to the tunnel edge.

```yaml
networkPolicy:
  ingress:
    enabled: true   # default
  egress:
    enabled: true   # also populate mcpServers
```